**Worked example: running the offset self-check in Claude for Manufacturing**

The offset self-check is Part 3 of the time interview in the Claude for Manufacturing onboarding skill, and `time-config.md` calls it the point of the whole interview. A declared time configuration is only a claim, and this check tests it against real data. The case below is hypothetical.

*Step 1: find one event recorded in two systems.* The file suggests three kinds: a production work order with a completion timestamp in both the ERP (enterprise resource planning system) and the MES (manufacturing execution system) export, a downtime event in both the maintenance record and the historian window, or a shipment in both the ERP and the planning export. Suppose the plant picks a completed work order.

*Step 2: convert both timestamps into one zone*, using the zones declared for each system in Part 1 of the interview.

*Step 3: compare.* The two should agree to within the systems' own recording granularity. In this case, the MES time lands exactly one hour later than the ERP time.

*Step 4: report the observed skew.* The skew is reported whether or not it is zero, because a zero result confirms the configuration.

A whole-hour offset like this one means a timezone declaration is wrong, or a naive data source (one whose timestamps carry no zone) was assigned the wrong zone. The response is to re-ask the Part 1 clock questions for that system. Had the offset matched a daylight saving time (DST) transition, it would indicate a system recording standard time all year or converting inconsistently. That skew is recorded and flagged, and it recurs twice a year.